**If I move a colleague from Standard to Premium halfway through the month, do we pay for a whole Premium seat?**

*She needs the upgrade now, but we've already paid for her Standard seat on our Claude Team plan and I don't want to pay twice.*

You pay only the gap between the two prices, and only for the time left. On a Claude Team plan purchased directly on the web, upgrading a seat from Standard to Premium mid-cycle charges the prorated price difference for the rest of the billing cycle. Expect the invoice right away: it's sent as a seat change invoice when the owner makes the upgrade, and the amount isn't saved up for your next renewal invoice.